During a live election-night broadcast, a TV station wants Claude silent in the control-room channel, which two workspaces in its Slack Enterprise Grid share. An engineer reads the channel under the news workspace, sees Claude turned off, and is about to tell the producer it's handled.

The read used the Claude Tag API, a beta for Claude Enterprise organizations only, with `include_inherited` set to `true`. It returned `"enabled": false` in `settings`, and `sources` named the level that set it.

For a channel shared across Grid workspaces, that value isn't proof. Claude can be on because it's turned on for the same channel under another workspace, here the engineering one. The engineer should check the channel's setting under that workspace too. The Slack defaults, the organization-wide values set in claude.ai, also deserve a look, because in a shared channel Claude might use only those, whatever the API returns.